A connection to cue.humanmeetsai.com is one of two things that come with a Claude marketplace plugin for turning notes into presentations. That connection is provided by the component named Cue. Beside it sits a second component, cue-decks, which handles creating and revising decks and documents in cue. Both Cue and cue-decks are included in the plugin Cue — Beyond Slides.